Describing message shapes without running code

A protocol specification needs a clear notation for data structures and types, so that readers can see what each message looks like. For the JSON messages of the Model Context Protocol (MCP), the official specification on GitHub fills that need with a programming language used only as a descriptive tool, with nothing being executed. The language it picked for this convenience is TypeScript.